**What SDK-based automatic context compaction discards**

SDK-based automatic context compaction (`compaction_control` in the Anthropic Python SDK, 0.74.1 or later) removes detailed earlier content when it clears the history. In the support-ticket demo of the November 24, 2025 Claude Cookbook tutorial, the discarded material included full classifications, knowledge base search results and drafted responses. The agent continued with only the summary written at compaction time. As a result, it was not carrying the full tool results from tickets 1-4 while it worked on ticket 5. Server-side compaction was the tutorial's recommendation for Opus 4.6.